**Q: I'm watching our model endpoint and I see more calls from Claude for M365 than messages my users actually typed. Is something misconfigured?**

Extra calls are expected. In addition to chat messages, Claude for M365 sends helper requests to the same model endpoint. Three kinds occur in every Office app:

- They summarize a conversation that has grown long.
- They write the status line the user sees while Claude thinks.
- When memory is on, they check an entry before Claude saves it.

Word, PowerPoint, and Outlook have further helper requests of their own, such as checking a slide's appearance after an edit. The add-in also sends short test requests to learn which models and features your endpoint supports.